**Q: We just moved to a Team plan, and I assumed Claude Code's Remote Control came switched on. I get "Remote Control is disabled by your organization's policy". Is there a local setting I missed?**

On Team and Enterprise plans, Remote Control is off by default, so this message is expected until an Owner enables it. The Owner goes to claude.ai/admin-settings/claude-code and turns on the **Remote Control** toggle, which is a server-side organization setting. This explanation applies once the other causes are ruled out: an error mentioning `disableRemoteControl`, the HIPAA configuration, missing permissions in Enterprise custom roles, or a Zero Data Retention banner. With that banner showing, an Owner can't turn the feature on.